**When the Anthropic TypeScript client throws a `TypeError` over its options**

Passing two or more options from one group of five to the client in anthropics/anthropic-sdk-typescript is an error. The client refuses the combination, and the class it uses for the refusal is `TypeError`. For example, giving both a `profile` and an `authToken` is rejected. According to the CLAUDE.md guide for that repository, the full group covered by this at-most-one rule is `apiKey`, `authToken`, `credentials`, `config` and `profile`.